**Which images can be vetted for resizing ahead of time?**

Whether you can learn in advance that Claude would shrink an image depends on how the image is supplied. For base64 data embedded in the request, an advance check exists. For an image referenced by URL or file ID there is none, and the verdict arrives only when the Messages request itself is sent. The advance check consists of marking the block with `"transformations": {"oversized_image": "error"}` and submitting it to the Token counting endpoint, which mirrors the Messages API's rejection for embedded images but refuses URL and file ID images without retrieving them.